**My identity token expired two minutes ago. I thought clock skew allowance covered that?**

Two minutes is too long. Workload Identity Federation accepts a JWT whose `exp` claim is in the past only inside a 30-second skew window, and past that point Anthropic's token exchange returns `401 authentication_error`. The real question is why an old token was sent, and there are two things to verify. First, confirm that your identity provider is projecting a fresh token. Second, confirm that the Anthropic SDK is rereading the token file. When you point `ANTHROPIC_IDENTITY_TOKEN_FILE` at the token's path, the SDK rereads that file on every exchange, which keeps tokens that rotate on disk current.